**Worked example: answering a question about automatic updates and open source components**

Suppose a Claude user asks a colleague two things. Do Anthropic's consumer terms say anything about its software updating automatically? And do they say anything about open source code inside that software?

The colleague starts by finding the relevant revision. The Claude Help Center article "Terms of Service Updates" described changes to Anthropic's Consumer Terms of Service that came into force on April 15, 2024, and both topics appeared in it.

On the first question, the colleague can report that Anthropic clarified its terms about software updates in that revision. The clarified wording included the point that Anthropic may offer automatic updates to its software, with the stated aim of giving users access to the latest version. The operative word is "may": the summary described something Anthropic can offer and gave no schedule for it.

On the second question, the same revision made clear that Anthropic's software may include open source software. The updated terms also described how open source license terms interact with the Consumer Terms of Service.

The user then asks what exactly that interaction is. Here the colleague stops, because the Help Center article covered only the key changes in brief and did not spell out the rule. Anthropic itself encouraged people to read the updated Terms of Service in full, so the colleague points the user to that document for the precise wording.